`pause_turn` is not resumed by the Claude SDK tool runner (beta) in Python before `anthropic` 1.1.0 or in TypeScript before `@anthropic-ai/sdk` 0.121.0. On those releases, a turn paused by the server-side tool loop's iteration limit ends the runner, which hands back the paused response as its final message and raises no error. Code on such a version needs a manual loop, meaning its own request cycle: append the paused response unchanged as an assistant message, send the request again, and cap the number of resumes.